**Six event types in a Claude stream is hard to keep in my head. Is there some logic to the names?**

The prefix tells you the scope. A Claude Messages API stream reports at two levels, and each level has a start, a delta and a stop.

Events beginning with `message_` concern the reply as a whole: `message_start` carries metadata, `message_delta` carries `stop_reason` and usage, and `message_stop` marks the message complete.

Events beginning with `content_block_` concern one content block, a single piece of the reply such as text or a `tool_use` call. `content_block_start` opens the block, `content_block_delta` delivers increments of it, and `content_block_stop` closes it.

In a TypeScript `switch (event.type)`, rendering code generally belongs under the block-level cases, while bookkeeping for the whole reply belongs under the message-level ones.